A cloud administrator at a retailer has already uploaded a certificate to an app registration in Microsoft Entra and mounted the key and certificate under `/etc/gateway/`. She now needs the exact settings that make the Claude apps gateway use them.

This `oidc` block in `gateway.yaml` authenticates the gateway to an Entra tenant with a certificate:

```yaml
oidc:
  issuer: https://login.microsoftonline.com/<tenant-id>/v2.0
  client_id: <application-id>
  token_endpoint_auth_method: private_key_jwt
  client_assertion:
    private_key_pem: ${file:/etc/gateway/idp-client.key}
    certificate_pem: ${file:/etc/gateway/idp-client.crt}
```

She fills in her tenant ID and application ID. The `private_key_jwt` method makes the gateway sign a short-lived JWT with the private key instead of sending a secret, and the `${file:...}` references load the contents of the mounted files. The block has no `client_secret`, because the gateway refuses to start when one is set with `private_key_jwt`. The gateway server needs Claude Code v2.1.284 or later.